Keeping track of who is in a Zoom Video SDK for Web session means watching for arrivals, departures and changes to people already present, for example a new name or a change in mute or video. The SDK reports each kind with its own event, and every payload is an array of `Participant` objects. Arrivals come through `user-added`, departures through `user-removed`, and property changes through `user-updated`.

```typescript
client.on('user-added', (payload: Participant[]) => {});   // joined
client.on('user-removed', (payload: Participant[]) => {}); // left
client.on('user-updated', (payload: Participant[]) => {}); // properties changed
```